**Who replaces the SPIRE token before it expires?**

With SPIRE's built-in settings, the signed identity token (JWT-SVID) that a workload exchanges for Claude API access is good for 5 minutes. Something therefore has to keep requesting new ones from the SPIRE Agent socket, for the right audience, and keep the copy in a file current ahead of each expiry. A sidecar utility named spiffe-helper does that work. Daemon mode is its default behavior, and `daemon_mode = true` can be added to spell it out.